**I've always written "IMPORTANT" and "YOU MUST" in CLAUDE.md to make rules stick. Claude Code still misses one. More caps?**

More emphasis is unlikely to help. Words like "IMPORTANT" and "YOU MUST" rarely rescue a rule that Claude keeps missing. Current models follow a plainly worded line, and piling on emphasis mostly causes Claude to over-apply the rule.

Word the rule plainly, then work out which problem you have. If the rule cannot bend under any circumstances, make it a hook, which is code that runs before Claude takes an action and can block it. If the rule is simply getting lost, make the CLAUDE.md file shorter. Every line in that file competes for Claude's attention, so cutting other lines gives the remaining rules a better chance of being followed.